**Q: So dpa-review does let Claude replace an entire clause in some cases, as long as it says so?**

Yes, as a last resort. The dpa-review skill in Anthropic's claude-for-legal privacy-legal plugin sets an order for redlining a Data Processing Agreement: replace a word before a phrase, a phrase before a sentence, restructure a subclause before replacing the sentence, and replace a sentence before the clause. A whole clause is replaced only when the counterparty's version is so far from the team's position that surgical edits would be harder to read than a fresh draft. The transmittal must then disclose it, for example: "We've replaced §8.2 rather than marking it up because the changes were extensive. Happy to walk you through the delta."